**The `reuse` key in Claude Approvals**

`reuse` is a rule key in the Claude Approvals policy file, `.claude/approvals.yml`. It states which earlier approvals and classifier answers go on counting once a push changes a pull request's diff. A `reuse` condition can read `claude/diff`, a classifier that rates how far the pull request has moved since an approval or an earlier answer. If `claude/diff` returns no answer, any condition that reads it keeps nothing.

```yaml
# in .claude/approvals.yml, on a rule
    reuse:
      seats: "claude/diff <= same_intent"
```